**Q: The design-handoff template just splits desktop and mobile, right?**

Not quite: there is a tablet row as well. The Responsive Behavior table in the output template of the `design-handoff` skill, from the design plugin in Anthropic's anthropics/knowledge-work-plugins repository, uses three breakpoints, which are the screen-width ranges where a layout changes. Desktop is above 1024px, tablet runs from 768 to 1024px, and mobile is below 768px. The table appears in the template like this:

```markdown
| Breakpoint | Changes |
|---|---|
| Desktop (>1024px) | [Default layout] |
| Tablet (768-1024px) | [What changes] |
| Mobile (<768px) | [What changes] |
```

Desktop holds the default layout, and the other two rows record what changes.